**Q: Am I right that software development is where leaders expect AI agents to make the biggest difference?**

Overall, yes. Respondents to the 2026 State of AI Agents Report on claude.com most often picked software development (57%) as an area where AI agents would have the biggest impact over the next 12 months. Customer service was just behind at 55%, then marketing and sales at 46% and supply chain, logistics and operations at 44%. The result depends on company size, though. Software development was named by 60% of mid-market companies and 61% of enterprises, but only 41% of startups and SMBs, who more often chose customer service (52%) and marketing and sales (49%).